**Where to deploy `allowedProviders`**

`allowedProviders`, the Claude Code managed setting (v2.1.285 or later) that names the services a machine may reach Claude through, belongs in whichever managed source carries the rest of your policy on managed machines. Setting it only in server-managed settings gives weaker coverage, because such a list reaches just the sessions that fetch your organization's settings. Treat that placement as a convenience for machines that device management can't reach. It does not amount to enforcement.